Suppose an end customer tells a platform built on Claude Platform that they have applied for zero data retention (ZDR) and asks for it to be switched on. The platform has one check to make before agreeing: whether that customer's status has reached `active`. The status to look at is the end customer's data retention exemption, and the check comes ahead of giving ZDR to the customer behind that user profile.